The `start` skill in the partner-built Zoom plugin for Claude lists mistake prevention among its jobs. It aims to prevent common early mistakes in Zoom integrations and singles out two of them: confusion between the Meeting SDK and the Video SDK, and confusion between the REST API and MCP. The skill is the default entry point of the plugin, which is stored at `partner-built/zoom-plugin` in the anthropics/knowledge-work-plugins repository.